The last thing `/claude-api migrate` hands over is a checklist for the developer. This subcommand of the `claude-api` Agent Skill edits a codebase so that it targets a newer Claude model, but it leaves some verification to you. The list typically names three areas: integration tests, prompts that control length, and new baselines for cost and for rate limits.